**Q: My Claude Code Remote Control sessions have names that seem to begin with my computer's name. Am I right that it's using the hostname?**

You're right. Claude Code 2.1.92 changed Remote Control session names so that the default prefix is your machine's hostname. On a machine called `myhost`, a session might be named `myhost-graceful-unicorn`, with the hostname first and the rest of the name after it. The hostname is only the default. To put something else at the front of the session name, override it with the `--remote-control-session-name-prefix` flag.